**Can hundreds of people learn a tool in one sitting?**

A learning and development manager had a single afternoon slot on the company calendar and doubted that a big group could do anything real in it. Anthropic's Q&A with PwC offers a reference point. PwC trained 400 leaders and consultants on Claude Code in one session lasting about an hour, and that session had them building apps in under an hour. Partner Ussama Baggili framed the planning question as how to get 400 people to pace through a real training in about an hour and walk out energized. He said that, whether or not the results were perfect, people left positive and optimistic about Claude Code and about why they needed it.